Before approving a new dependency, the reviewer of a volunteer scheduling app asks two things: how much the team must learn per endpoint, and whether they will be stuck when the Claude API gains something the library doesn't yet know.

The Anthropic C# SDK uses one pattern throughout. Build an instance of a `Params` class, pass it to the corresponding client method, and receive the response deserialized into a C# class. For messages, `client.Messages.Create` takes `MessageCreateParams` and returns `Task<Message>`:

```csharp
using Anthropic;
using Anthropic.Models.Messages;

AnthropicClient client = new();

MessageCreateParams parameters = new()
{
    MaxTokens = 1024,
    Messages = [new UserMessageParam { Content = "Draft a shift reminder." }],
    Model = Model.ClaudeOpus5_6,
};

var message = await client.Messages.Create(parameters);
```

On the second question, the SDK is typed for convenient use of the documented API, but it also supports working with parts of the API that are undocumented or not yet supported.